A gap of a tenth of a second was not significant at the top of a chat agent comparison on the Claude API. Behind the 2.3-second leader, two configurations posted a median task time of 2.4s and counted as ties: low effort with prefetch, at 97.7% accuracy, and medium effort with prefetch and bigger pages, at 97.9%. Both ran Opus 5.5 with fast mode, as did all eight of the quickest settings clearing the 95% bar. This ranking comes from the Claude latency optimization cookbook published November 2, 2026.